# How to run a single-team pilot of Claude Desktop on 3P with a service-account key

A service-account key is the quickest way to connect Claude Desktop on 3P to Google Cloud's Agent Platform (formerly Vertex AI), and it fits a proof of concept or one team. Before you begin, make sure you have a Google Cloud project with Owner or Editor access.

**Prepare the project.** This work happens once per project and is needed whichever authentication approach you use.

1. In the Google Cloud console, enable the **Vertex AI API** for the project.
2. Open Model Garden, find each Claude model you intend to deploy, and click **Enable** on it. Availability differs between regions, so enable the models in the region you will set as `inferenceVertexRegion`.

**Create the credential.**

3. Create a service account in the project.
4. On the project's **IAM** page, grant that service account the **Vertex AI User** role (`roles/aiplatform.user`). If your organization uses a narrower custom role, it must contain at least `aiplatform.endpoints.predict`.
5. Download the service account's JSON key.

**Prepare the devices.**

6. Use your device-management tooling to place the key file at a fixed path on every pilot device.
7. Set `inferenceVertexCredentialsFile` to that path.

**Know the limits before you expand.** Every device now holds a copy of a long-lived secret. All pilot users also act as the same service account, so Cloud Audit Logs cannot attribute activity to an individual person. For these reasons the key-file approach is not recommended for a broad rollout.